The `upcoming_runs_at` array inside `schedule` comes back populated when you create a Claude Managed Agents scheduled deployment (beta), and its purpose is confirming that the cron schedule was set correctly. Values are UTC timestamps. For `"0 20 * * 5"` in `America/New_York`:

```json
"upcoming_runs_at": [
  "2026-05-09T00:00:00Z",
  "2026-05-16T00:00:00Z",
  "2026-05-23T00:00:00Z"
]
```

These entries show the exact configured schedule. Real execution differs slightly, because jitter, a timing offset used to distribute load, is applied to it.